A backend developer notices that her prototype splits up the whole product manual and converts every piece to numbers each time someone asks Claude a question. She suspects some of that work is in the wrong place.

It is. In retrieval-augmented generation (RAG), as presented in the Claude Academy course on Claude with Google Cloud's Vertex AI, the work falls into two phases. Chunking the source documents, generating embeddings (numerical representations of the chunks) and storing them in a vector database are preprocessing, done ahead of time. After that the system waits for a user. Each time a query is submitted, the rest happens automatically: the query goes through the same embedding model, the database returns the closest chunk, and that context is provided to Claude with the question. She should move chunking, embedding and storage out of the request path and keep only those query steps there.